In a monorepo mixing Python services, Rust libraries, and a React app, a developer's searches drown in hits from the wrong language. She also needs to find a function call whose arguments spill across several lines, which her searches keep missing.

Claude Code's Grep tool, which searches file contents, handles both. Claude can restrict it by file with the `glob` parameter, for instance `**/*.tsx` for the React components, or by language with the `type` parameter, such as `py` or `rust`. For the wrapped call, the default is the obstacle: a pattern matches inside one line only. Setting `multiline: true` lets it cross line boundaries. On macOS, Linux, and WSL, Grep isn't in the default tool set, and naming it in `--tools` or `--allowedTools` at startup makes it available.